**Q: We're building on the Claude Messages API browser toolset, and the thing running our browser has no access to our application's disk. How are we supposed to hand files to an upload field?**

The `file_upload` action has a field for this case, `document_ids`. It holds references to files that the harness has staged, and it is meant for deployments where the browser executor cannot read the caller's filesystem.

The other field, `paths`, holds file paths on the browser executor's own filesystem. A path therefore refers to the executor's side, which is why it won't reach files that live only with the caller.

Both fields are optional arrays of strings (or null), and an array must contain at least 1 item (`minItems: 1`). A `file_upload` call needs at least one of `paths` or `document_ids`.